**Profile and credentials look right, but the 403 `user_profile_billing_not_authorized` persists. What's the next thing to look at?**

Read the connection status for the app you expect. In Claude Platform OAuth linked billing (beta), two values explain the refusal:

- `not_connected`: the customer hasn't linked through this app. A link made only through another of your apps, such as a separate test app, doesn't count here.
- `disconnected`: the connection has ended. `last_revoked_reason.type` gives the reason, and your User profiles page shows the profile as **Unlinked**.

In both states, the customer must link through this app before you can bill them. Until then, a request can bill only you, using `bill_to: "self"` in `billing_policy`.